**Q: I'm new to agents that run on their own, and slides full of theory don't help me much. Will the Cognition and Anthropic webinar actually show anything working?**

It includes real demos. The on-demand webinar "Mastering Async Agents: Production Insights from Cognition Labs" offers practical implementation guidance for async agents, the kind that work independently on complex tasks, and its demos show three things: task definition, collaboration patterns and monitoring. Alongside the demos, the session goes through usage patterns and best practices, presented as lessons learned from production deployments. Cognition, which makes the AI Software Engineer Devin, is represented by co-founder Walden Yan, who speaks with Jeremy Hadfield of Applied AI at Anthropic.